The BioRender connector lets Claude suggest templates and icons for journal figures and graphical abstracts. A researcher supplies the text of a paper's key findings, and the suggestions serve as a basis for publication visuals. An example request describes a graphical abstract about CRISPR-Cas9 gene editing in plant cells that should show the Cas9 protein, guide RNA, DNA double-strand break and DNA repair process, then asks for templates on CRISPR mechanisms and plant cell structures.